A developer at a property-management company wrote a tool that generates monthly invoices for every tenant in a building, a job that runs for a long time. Staff will trigger it from claude.ai. As written, each run creates a fresh set of invoices, so running it twice would bill tenants twice.

The tool lives on a private Model Context Protocol (MCP) server that claude.ai reaches through a Claude Enterprise MCP tunnel. Calls over the tunnel can be interrupted, so the recommended practice is to make long-running tools safe to repeat. For this product, one approach is to have the tool check whether an invoice already exists for a given tenant and month, and to create only the missing ones. A second call after an interruption then completes the batch without producing duplicates.